Subtitle translators at a film studio work with a tool that attaches a long style guide and glossary to each batch of lines. The developer marked that material for reuse but has no evidence that reuse is happening, and some calls stream while others do not.

Prompt caching on the Claude API reports its own results. Two fields show cache performance:

- `cache_creation_input_tokens` is the number of tokens written to the cache when a new entry is created.
- `cache_read_input_tokens` is the number of tokens retrieved from the cache for this request.

For an ordinary call, both sit within `usage` in the response, which the Python SDK can print:

```python
print(response.usage.model_dump_json())
```

For a streaming call, the fields come in the `message_start` event. If both values are 0, the prompt was not cached, likely because it is shorter than the model's minimum cacheable length.